**Q: I'd like my Zoom video session in React to close down when the host walks away, and maybe not join the instant the page loads. Are there settings for that?**

Both are settings on the options object, the last argument of the `useSession` hook in `@zoom/videosdk-react`. `endSessionOnLeave` decides whether the session ends when the host leaves, and `waitBeforeJoining` sets a delay before auto-joining. The same object also accepts `disableVideo`, `disableAudio`, `language` and `dependentAssets`. The Zoom plugin's React Hooks reference shows all six with these example values:

```tsx
{
  disableVideo: false,
  disableAudio: false,
  language: "en-US",
  dependentAssets: "Global",
  waitBeforeJoining: 0,     // Delay before auto-joining
  endSessionOnLeave: false, // End session when host leaves
}
```

For your case, change `endSessionOnLeave` to `true` and give `waitBeforeJoining` a value above `0`.